# How to Get From an FTO Triage to Patent Counsel

These steps are for a non-lawyer who has run `/ip-legal:fto-triage`, the freedom-to-operate (FTO) skill in the ip-legal plugin of Anthropic's claude-for-legal repository. The skill gives a first look at potentially blocking patents and prepares material for a meeting with an attorney.

1. **Read the 1-page brief.** For non-lawyer users, the skill has Claude write a summary intended to shorten the attorney conversation. Expect the product description, the jurisdictions in scope, the search run and its gaps, the patents surfaced with their claim-chart first-pass reads, the open questions, and three questions to put to the attorney.

2. **Start with a referral service if you have no counsel.** The skill suggests your professional regulator's service: the state bar in the US; the SRA or Bar Standards Board in England & Wales; the Law Society in Scotland, Northern Ireland, Ireland, Canada or Australia; or the local equivalent. Say plainly that you want registered patent counsel.

3. **Check registration.** According to the skill, US patent work requires a registered patent attorney or patent agent, and some lawyers are not registered. A directory is maintained by the USPTO Office of Enrollment and Discipline. For other jurisdictions, look in the relevant patent office register, for example the EPO or UK IPO.

4. **Bring the decision tree and leave the choice to the lawyer.** The skill closes with a tree of next steps, built per `## Outputs` in the plugin's CLAUDE.md. It begins from five defaults (draft the X, escalate, get more facts, watch and wait, something else), which are "a starting point, not a lock-in" and are customized to your triage. The lawyer picks among them.